`/ship` in the Claude Code VS Code extension and in the Desktop app's Code tab can show a card that waits for your answer before it commits and pushes. **Allow** lets `/ship` commit, push, and open the pull request, and Claude reviews the change afterward. **Deny** ends `/ship` without a review, although a watch (Claude's ongoing work on a pull request) that is already running continues. In some cases, such as a public repository or sandboxing turned on, `/ship` skips both the card and its own commit and push.